**How to write a prompt for Sora 2 Image-to-Video in QuickDesign**

The QuickDesign skill gives a four-line skeleton for `sora2-i2v`, its slug for Sora 2 Image-to-Video:

```
<scene description with subject + setting + lighting + mood>.
The person says: "<verbatim quoted speech>".
No music score. No subtitles or on-screen text.
<aspect ratio> format.
```

1. **Describe the scene.** Cover the subject, the setting, the lighting and the mood. This line matters more than it would with Seedance R2V (Seedance 2.0 reference-to-video), where long descriptions dilute the reference. Sora 2 offers no `@Image1` label to lean on, so the words do real work. The skill's advice is to stay descriptive while keeping it tight.

2. **Know what the image can do.** Sora 2 accepts one `--image` and understands no `@Image1` or `@Image2` labels. The skill treats that image as a hint only, and small details such as shirt color or room props are sometimes reinterpreted. If the clip must show a product faithfully, the skill considers Sora 2 less reliable and recommends Seedance R2V instead.

3. **Quote the speech verbatim.** Put the exact words inside quotation marks after `The person says:`.

4. **Keep both suppression sentences.** Sora 2 generates native audio, and although its music bed is less aggressive than Seedance's, it can still add one, hence `No music score.` It shares Seedance's habit of hallucinating subtitles, hence `No subtitles or on-screen text.`

5. **End with the format.** The last line is the aspect ratio followed by the word `format.`